One additional tool round and a stretch of inert prompt text sit at opposite ends of the cost scale in a Claude app. A tool round is another cycle of Claude calling a tool and continuing with the result; inert text is prompt wording that triggers no action. In one measured decomposition of per-case cost, the single extra round added roughly a third, while the longer inert text was nearly free. That second finding carries a condition: it applies only when the text is served from the prompt cache.